**File-system, settings and store calls of the Claude Code `diff` mod**

The `diff` mod is the built-in Claude Code plugin behind the `/diff` pane of uncommitted changes. Its file-system calls on `$`, the first argument of its hook functions `($, e, next)`, are `fs.list`, `fs.read` and `fs.stat`. Beyond those, it calls `settings.read` from the `settings` group and both `store.get` and `store.set` from the `store` group.